Ben has blocked out Friday afternoon to stand up a gateway for his consultancy's Claude Code users. His laptop is new, and the last time he followed a cloud tutorial he lost an hour midway to missing tools and a permissions request.

For the AWS walkthrough of Claude apps gateway, he can check three account and tooling prerequisites in advance. First, he needs an AWS account with permission to create the example's resources: the ECS on Fargate service or EKS Deployment, the ECR repository, the RDS for PostgreSQL instance, the Secrets Manager secrets, the IAM role, and the internal Application Load Balancer. Second, the AWS CLI v2 must be both installed and authenticated. Third, Docker must be installed locally. The network, identity provider, and TLS hostname prerequisites are separate items that also have to be ready before he starts.